A user who asks what outreach is due, or who wants to get through their sequence or follow-ups on an XO Medtech campaign, is asking about the day's to-do list. In the XO Medtech plugin for Claude, the skill for that request is `daily-outreach-todo`, which goes through today's list contact by contact.